No S3 bucket has to be supplied, and nothing gets mounted in the sandbox, when a memory store in Claude Managed Agents for Amazon Bedrock (beta) uses the managed backend. The service looks after the memories itself. In the Memory Stores API, this backend, meaning the place where a store's memories are kept, is identified by one field:

```
type: "managed"
```

The object is named `BetaManagedAgentsManagedMemoryStoreBackend`, and it is the definition given for the type `BetaManagedAgentsMemoryStoreBackend`.